Two tool names, `search_assets` and `get_asset_details`, make up the tool list of a Claude marketplace plugin built for exploring enterprise data assets in Cloud Data Governance and Catalog (CDGC). An AI agent connected to this plugin's MCP server is offered that pair of tools. Both belong to the plugin called Informatica Catalog Discovery.